**How do I tag a key in Azure for Anthropic without wiping the `env=prod` and `owner=infra` tags it has now?**

Repeat them in the same command. Preparing an existing Azure Key Vault key for Claude's customer-managed encryption keys (CMEK) uses `az keyvault key set-attributes`, which replaces the tags on the key's current version. Any tag that you leave out of `--tags` is gone, so list each one as `name=value`:

```bash
az keyvault key set-attributes \
  --vault-name <your-vault-name> \
  --name <your-key-name> \
  --ops wrapKey unwrapKey \
  --tags anthropic-org-<ORGANIZATION_UUID>=true env=prod owner=infra
```

Run it in the Azure CLI or Cloud Shell, with your Anthropic organization ID in lowercase. Note the second effect as well: the command limits the key to `wrapKey` and `unwrapKey`. If the vault's network default action is `"Deny"`, run it from an address that the vault allows.